A sales representative starts a thread with Claude in Slack and is told that Claude hit the session rate limit. She is about to ask an admin for more budget, but that wouldn't help.

In Claude Tag, a reply saying that Claude hit the session rate limit, or is rate limited delivering a message, means a throughput limit was reached. These limits govern how quickly threads can be started and messages delivered. Claude names a short wait in the thread, usually a few seconds. She waits that long and re-sends the message.

Raising the monthly spend limit doesn't clear a rate limit, and the rate-limited request didn't spend anything. If her organization hits rate limits often, it should contact its account team.